After a campaign wrapped up, the director of a marketing agency removed four freelancers from the company's Claude account and waited for a refund or a smaller bill. Neither came.

The agency has a Claude Team plan purchased directly on the web, and on that plan members and seats are separate things. Removing a member frees the seat so that it can be assigned to someone else, but it generates no invoice and no credit, and it does not reduce the bill. Anthropic charges for the seats on the plan at the start of each billing cycle, whether or not people occupy them.

To pay less next time, an owner has to reduce the plan's total seat allocation before the plan renews. If the agency expects to hire replacements soon, it can instead keep the four open seats and assign them to the new people.